**I'm new to this and want to pick the safest numbering style for my MCP server. I also ship alphas and betas. What does the MCP Registry like best?**

Semantic versions and semantic prereleases get the strongest recommendation from the MCP Registry, which is in preview. A plain semantic version looks like `1.0.0`. A semantic prerelease adds a hyphen and a label, so your early builds are covered by strings such as `2.1.3-alpha`, `1.0.0-beta.1` and `3.0.0-rc.2`. Put the string in the top-level `version` field of `server.json`. One ordering rule matters: a prerelease sorts before its corresponding regular version, so one published after that regular version is not marked "latest".